**I'm new to this, so sorry if it's obvious. If I hand Claude Code a job in a cloud session, do I need to keep the tab open and watch it the whole time?**

You don't. Claude Code cloud sessions, which run on cloud infrastructure and not on your computer, are built for delegating work that proceeds without you supervising it. The steps on your side are short: pick a GitHub repository and describe what you want done. Claude then carries out the task in the cloud. As soon as Claude has begun working, you can navigate away from the page entirely, and the task keeps going without you.